Getting a genuine reaction from a real human requires only a minimum surface area of the idea, which is what a lightweight prototype provides. Such a prototype serves as a functional sample for conversations with customers and investors and is not yet a real-world product. Two things should exist before it is built: a validated hypothesis and a stress-tested solution concept. In Anthropic's Founder's Playbook, this is the moment in the Idea stage when the founder brings in Claude Code to generate it.